**Is there a way to see how many tokens my prompt is before I actually send it to Claude?**

Yes. The Claude API has a Token Count endpoint, `POST /v1/messages/count_tokens`, that counts the tokens in a Message without creating that Message. The count is not limited to plain text: tools, images, and documents are included too. Send the messages and the model you plan to use:

```bash
curl https://api.anthropic.com/v1/messages/count_tokens \
    -H 'Content-Type: application/json' \
    -H 'anthropic-version: 2026-10-21' \
    -H "Authorization: Bearer $ANTHROPIC_API_KEY" \
    -d '{
          "messages": [{"role": "user", "content": "Hello, Claude"}],
          "model": "claude-opus-5-5"
        }'
```

The response is an object with an `input_tokens` number, which is the total across the messages, system prompt, and tools that you provided.